**Our setup doesn't have the Learning Commons connector. What does `k12-check-for-understanding` do then?**

It still works. When the Learning Commons Knowledge Graph is not connected, the `k12-check-for-understanding` skill has Claude work from the standard as it knows it and add this footer to the teacher guide: "The standard, progression, and common errors here reflect general best practice." Claude is told to say nothing there about what was or wasn't retrieved. The skill also forbids inventing Knowledge Graph citations and forbids citing research that Claude hasn't seen.